**When I use `--transform` on an `ant` list command, does my expression see the whole response or one row at a time?**

One item at a time, unless you ask otherwise. The global `--transform` flag of the Anthropic CLI (`ant`) applies a GJSON path, an expression that selects fields from JSON, to the response. On list endpoints the path runs against each item, so write it in terms of one item's fields:

```sh
ant beta:agents list --transform '{id,name}' --format jsonl
```

Combine `--transform` with `--format raw` and the path applies to the whole page. Always set a format when trying this on a list at a terminal; without one, the command opens the interactive `explore` TUI, which ignores `--transform` on lists.